Hiring, recruiting and candidate screening call for talking with people one at a time, and so do user research and customer interviews. A plugin listing in the Claude marketplace names all five of these as intended uses for one tool, which conducts the conversations by AI video and audio. That tool is Qode's Tracy AI Interviewer.